Between finishing the database backup and starting the new release, an upgrade of self-hosted Claude Managed Agents has one question to answer: has the encryption key ever been rotated over a possible leak? It doesn't matter how long ago the rotation took place. If the answer is yes, whether you run on Docker Compose or Kubernetes, use this point in the maintenance window to replace the signing key.